**Verdict line and tiles in a `claude plugin eval` report**

The verdict line and summary tiles sit at the top of the HTML report that `claude plugin eval` writes for a Claude Code plugin, and they answer whether the plugin helped across the whole suite. **Suite score** is the mean of the per-case with-plugin scores. **Ablation Δ** is how far that mean lies above or below the baseline score, which comes from running without the plugin. **Cases** counts the cases that met the threshold. **Perfect runs** is the share of with-plugin runs in which every grader, meaning every pass/fail check, passed.